Initial events and resources are restricted for scheduled deployments, which run an agent at set times, on a self-hosted Claude Managed Agents server. The server accepts only user messages as initial events and only memory stores as resources, which leaves repositories and uploaded files out. Apart from those limits, creation works as it does on the hosted service: point your client at your server, then create the scheduled deployment.